**Seat-based vs. usage-based: what changes in the data?**

*We're comparing Claude Enterprise plan types, and I own the reporting. Which parts of the Claude Enterprise Analytics API differ between them?*

Engagement and adoption data is not affected, since it is available on all Enterprise plans. The difference is in the cost and usage endpoints. On a usage-based plan, they report token usage and cost over time, both per user and for the organization as a whole. On a seat-based plan, those same endpoints reflect usage credits only. Also note that these cost and usage report endpoints are legacy but remain supported, and that a new integration should use the Usage and Cost Analytics API.